Suppose API callers tag sessions with a `team` metadata key, and your assertion callback wants to know the team before it returns a signed assertion for a model gateway. A self-hosted Claude Managed Agents server using the `oauth_exchange` supplier forwards no metadata keys by default. After you name `team` in `inference.credentials.assertion.forward_metadata`, its value shows up under `session.metadata` in the body of the request to the callback. Treat it as a claim made by whoever called the API, and check it against records you keep yourself.